**I'm new to this and just got a Claude API key. What do I actually type to start the Anthropic Computer Use Demo?**

Export the key as `ANTHROPIC_API_KEY`, then start the Docker container. If you misplace the key, you can find it in the Claude Console.

```bash
export ANTHROPIC_API_KEY=%your_api_key%
docker run \
    -e ANTHROPIC_API_KEY=$ANTHROPIC_API_KEY \
    -v $HOME/.anthropic:/home/computeruse/.anthropic \
    -p 5900:5900 \
    -p 8501:8501 \
    -p 6080:6080 \
    -p 8080:8080 \
    -it ghcr.io/anthropics/anthropic-quickstarts:computer-use-demo-latest
```

Replace `%your_api_key%` with your own key. The `-e` line hands the key to the container, the `-v` line mounts your `.anthropic` directory so that settings persist, and the four `-p` lines publish ports 5900, 8501, 6080 and 8080. After the container starts, open http://localhost:8080 in a browser.